A coworking chain gives each of its 310 locations a workspace inside one Slack Enterprise Grid. After an owner connects the Grid in claude.ai, the developer's script loops over all the workspace IDs, and many lookups fail with `404`.

This follows from how the Claude Tag API (beta, for Claude Enterprise organizations only) handles Grids. A workspace is set up when Claude Tag holds a settings record for it. Connecting a single workspace sets that workspace up. Connecting a Grid sets up at most 200 of its workspaces, and this happens shortly after the connection, not at the same moment.

A lookup by Slack ID for a Grid workspace that isn't set up returns `404` instead of an empty list. The script shouldn't read that as a bad ID by default. An owned workspace becomes set up on Claude's first use in it or on the first Set Up Slack Channel request for one of its channels.